Before rescheduling when its app-store review tagger gets a reasoning boost and an extra tool, a mobile studio wants evidence about whether labels get worse.

Anthropic scored accuracy alongside cost in an August 2026 triage-agent test on Claude Sonnet 5 with the Claude API's 5-minute prompt cache. The changes were an effort switch from low to default and one added tool, timed around compaction, which summarizes older context. Accuracy averaged 14.2 of 20 labels in each of the three August 24 arms: no changes, changes mid-session, and changes on the first request after compaction. The August 25 arm, which made the changes on the request that triggered compaction, averaged 14.7.

The August 24 arms had five sessions each and the August 25 arm had six. Cost separated them more clearly: $0.75 USD per session right after compaction, $0.95 USD mid-session, and $0.92 USD on the triggering request.